**Q: What's in an Agent SDK session summary, and can I trim the `data` blob to the fields I care about?**

Leave `data` intact. A `SessionSummaryEntry` is the per-session metadata record that a Claude Agent SDK `SessionStore` returns from `listSessionSummaries`. In TypeScript:

```typescript
type SessionSummaryEntry = {
  sessionId: string;
  mtime: number;
  data: Record<string, unknown>;
};
```

Python uses `session_id`, `mtime`, and `data`. The `data` field is opaque state owned by the SDK, so persist it verbatim without interpreting it. The `mtime` field is the storage write time of the sidecar, the summary record kept alongside the transcript. It must share a clock source with the `mtime` values that your store's `listSessions` method returns, so take both from the same clock.